**I copied a `prompts/get` example that only had `name` and `arguments` in its params. Is that a complete request for MCP 2026-07-28, or am I missing something?**

Something is missing. In Model Context Protocol (MCP) specification version 2026-07-28, every request MUST include the required `_meta` fields, and that covers `prompts/list` and `prompts/get` like any other request. The specification's request examples for prompts leave `_meta` out purely for brevity, so a request copied from them is incomplete.

`_meta` is the request metadata, and it comprises these keys:

- `io.modelcontextprotocol/protocolVersion`
- `io.modelcontextprotocol/clientInfo`
- `io.modelcontextprotocol/clientCapabilities`

Add the required `_meta` fields to each prompts request that your client sends, whether it is listing the server's prompt templates or fetching a single one.